A developer embeds Anthropic Sandbox Runtime (srt) as a library and shows users their blocked paths. One function no longer compiles, and a status line prints `[object Object]`.

The four filesystem lists of `SandboxRuntimeConfig` (`denyRead`, `allowRead`, `allowWrite`, `denyWrite`) are of type `FilesystemPathEntry[]`:

```ts
(string | { path: string; literal: true })[]
```

The object form marks an entry as an exact path, and `getConfig()` gives entries back in the form they were given. Code that reads an entry as a string stops compiling. This expression gives an entry's path:

```ts
typeof entry === 'string' ? entry : entry.path
```

The status line is the quieter problem. A list joined into text prints `[object Object]` for a marked entry without any compile error, so she applies the expression to each entry before joining.